**To see how many old-format Office files and encrypted files people upload, I'm tallying `legacy_binary` and `encrypted` from Inference hooks. Are those totals accurate?**

Both can undercount. These are `reason` values under `sensitivity_labels.type` `unreadable` in a file frame, which Anthropic sends your AI security server for a checked upload. They explain why a Microsoft Purview label couldn't be read, and they aren't a full classification of files.

`legacy_binary` appears only when a file is in an older binary Office format and no label could be read. An old file whose label is readable arrives as `found`. `encrypted` means the file is encrypted or rights-protected, but not every such file gives that reason.

File checks are a beta part of Inference hooks, which only Claude Enterprise organizations can use.